**My CI job runs `claude ultrareview` and now it just refuses. What changed?**

Claude Code 2.1.309 (October 22, 2026) changed `claude ultrareview` to require workspace trust. On a terminal it asks you for that trust; anywhere else it refuses. A script has two ways through. The first is the `--trust-workspace` flag, which takes no value, so a PR number or base branch must come before it:

```bash
claude ultrareview 482 --trust-workspace
```

The second is an environment variable that disables the check:

```bash
CLAUDE_CODE_DISABLE_ULTRAREVIEW_TRUST_CHECK=1 claude ultrareview 482
```

Run `claude --version` to confirm whether your CI job has 2.1.309 or later.